A freelance consultant who audits infrastructure for small clients is drafting a proposal. One client keeps its data in Rapid7 and asks whether an AI assistant could work with the logs there, and the consultant wants to cite the exact tool names.

The Claude marketplace lists Rapid7 Platform MCP, a plugin that lets an AI product connect to Rapid7 data using a secure MCP gateway. Six of its ten tools carry the `mcplogsearch` prefix:

```
mcplogsearch.mcp_log_search_inspect_log
mcplogsearch.mcp_log_search_list_logs
mcplogsearch.mcp_log_search_list_pcqs
mcplogsearch.mcp_log_search_query_logs_poll
mcplogsearch.mcp_log_search_query_logs_start
mcplogsearch.mcp_log_search_query_pcq
```

Going by the names, one inspects a log, two list items (logs and pcqs), and three are queries: `query_logs_start`, `query_logs_poll` and `query_pcq`. The plugin's other four tools use the `mcpidrcore` prefix.